A confusing symptom can appear while you restore a database backup of self-hosted Claude Managed Agents on Kubernetes: the servers report ready, yet the command that deploys the old server chart still fails.

```bash
helm upgrade cma-server kubernetes/server/chart --namespace cma-server -f cma-server-values.yaml --wait
```

The restored database knows only the environment keys that existed at backup time, and later ones are gone. One key that may date from after the backup belongs to the component that manages sandboxes, so look at the dispatcher's environment key.